**Q: I've built plenty of ordinary tool-use agents on the Claude API. Which workloads are worth moving to programmatic tool calling?**

Three patterns suit it particularly well. In large data processing, code filters or aggregates tool results before they reach Claude's context. In multistep workflows, tools are called one after another or in a loop without sampling Claude between calls, which saves tokens and latency. With conditional logic, the code decides what to do next from intermediate tool results. All three follow from the design: Claude writes Python that calls your tools inside a code execution container. You need the code execution tool at version `code_execution_20260120` or later and a supported model, such as `claude-sonnet-5-6`.